**Taking a user out of an RBAC group (Anthropic TypeScript SDK, beta)**

When a person should no longer belong to one of an organization's role-based access control (RBAC) groups, the request is a DELETE on /v1/organizations/rbac_groups/{rbac_group_id}/members/{user_id}. In the Anthropic TypeScript SDK, pass the user ID positionally, followed by the params object. Don't copy the pattern of listing or adding members, where the group ID comes first. The result is a `BetaDeletedRBACGroupMember`, and the beta method that does this is `client.beta.organization.rbacGroups.members.remove`.

```ts
const removed = await client.beta.organization.rbacGroups.members.remove(userID, { ...params });
// removed: BetaDeletedRBACGroupMember
```